**Tool restrictions in programmatic tool calling**

Programmatic tool calling on the Claude API lets code that Claude writes invoke tools within a code execution container (`code_execution_20260120` or later), but some tools are excluded. Tools provided by an MCP connector cannot be called this way. Neither can the computer use toolset (`computer_toolset_20260801`) or the browser use toolset (`browser_toolset_20260801`). On both toolsets the `allowed_callers` field, which states who may call a tool, accepts `"direct"` and no other value.